**The `budget` field on session creation (Claude Managed Agents, Python)**

The `budget` field is an optional argument to `client.beta.sessions.create` in Claude Managed Agents (beta). It sets a hard spend cap for the new session. The object holds `type`, which is always `"limit"`, and `max_list_cost`, which is the cap itself, with `amount` in US cents. This Python SDK call caps the session at $1.25:

```python
session = client.beta.sessions.create(
    agent=agent.id,
    environment_id=environment.id,
    budget={
        "type": "limit",
        "max_list_cost": {"amount": "125", "currency": "USD"},
    },
)
```